A contractor building an internal tool for a sales team needs her page to announce which Zoom features it will use and to learn where it has been opened. One call does both in the Hello World Zoom App from the Zoom plugin, a partner-built Claude plugin in anthropics/knowledge-work-plugins. The page initializes the Zoom Apps SDK, held in `sdk`, with `sdk.config()`:

```javascript
let sdk = window.zoomSdk;

const configResponse = await sdk.config({
  capabilities: [
    'shareApp',
    'getMeetingContext',
    'getUserContext',
    'openUrl'
  ],
  version: '0.16'
});

const context = configResponse.runningContext;
```

The example runs this call inside an async `init()` function. It passes four capabilities and version `'0.16'`. The response's `runningContext` field tells where the app is running; the example prints it after "Running in:" and uses it to decide whether to show meeting details.